The founder of a small robotics startup likes what Claude Code does for her firmware team and would happily let Anthropic learn from their work. Her team has no way to do that by default, since commercial usage is not trained on.

The Development Partner Program is the route for this. It is an explicit opt-in, and an organization admin can enroll the organization in it. Once opted in, Anthropic may use the materials provided to train its models.

Availability depends on how the team reaches Claude. The program is offered only for Anthropic's first-party API. If the startup runs Claude Code through Amazon Bedrock or Google Cloud's Agent Platform, it cannot take part, so she should confirm which provider the team uses before asking her admin to opt in.